Cutting a poisoned tool output out of a Claude conversation altogether would leave its `tool_use` block without the result it needs. The block is therefore kept and emptied of the injected instructions, with a brief note in their place. Two more jobs remain: checking the tool calls that came after the injection and reversing them where necessary, and deleting all later `thinking` and `redacted_thinking` blocks. What stays in the history is a `tool_result` holding only the note.